Three pieces of information describe an MCP server to a Claude Managed Agents agent: the kind of entry (`"url"`), a name for the server, and the address where it is reached. A secret is not among them, because auth is stored separately in a vault. Ruby code puts the three into one hash per server and hands the hashes to the beta `client.beta.agents.create` call as its `mcp_servers:` array.

```ruby
agent = client.beta.agents.create(
  name: "GitHub Assistant",
  model: :"claude-opus-5-6",
  mcp_servers: [
    {type: "url", name: "github", url: "https://api.githubcopilot.com/mcp/"}
  ],
  tools: [{type: "mcp_toolset", mcp_server_name: "github"}]
)
```